**Q: How do I force Claude Desktop to use only our third-party setup, with no Claude.ai sign-in?**

**A:** Set `deploymentMode` to `3p`. Claude Desktop v4.16336.0 (2026-11-03) added this third-party (3P) setting with three values: `3p` runs the app only on your third-party setup, `1p` only signed in to Claude.ai, and `any` as each person chooses.

Three cautions apply. The setting is not read from a bootstrap server. With `3p`, your provider or `bootstrapUrl` must be in the same profile, or Claude.ai's sign-in opens. Older versions read only `disableDeploymentModeChooser`, which Setup no longer offered as of that release, so set that key to `true` as well when you choose `3p`.